# How to route one domain through several identity providers in Claude

These steps set up split domains, where one verified domain signs in through more than one identity provider (an SSO application, with its SCIM provisioning if directory sync is used). The feature is in beta for Claude parent organizations enrolled in centralized management, on Enterprise plans and Claude Platform. Parent owners and admins manage identity providers and domains.

**Before starting**

Confirm that every organization under the parent uses SCIM directory sync or invite-only provisioning. A domain can't get a second identity provider while any organization uses just-in-time (JIT) provisioning, or while Microsoft Login is on for that domain. Your account team can help with turning off Microsoft Login or discuss split domains with JIT.

**Steps**

1. On the **Identity providers** tab, select "Add identity provider" and enter a name that users will recognize, such as "Okta (US)". Open it, select "Configure SSO" to connect the SAML or OIDC application, and select "Set up directory sync" to connect SCIM.
2. On its page, under **Single sign-on**, choose who can sign in with it and whether the sign-in page shows it. Finish this before attaching it to a domain, so it behaves as intended the moment users at that domain can use it.
3. On the **Domains** page, select the pencil icon in the **SSO sign-in at** column.
4. Select every identity provider the domain should use, clear any it should stop using, and select "Save".
5. In each child organization's admin settings, under **User provisioning**, turn on **Enable group mappings**. Select + on a role, assign a group and choose its identity provider.

**Afterward**

As long as a domain has more than one identity provider, no organization can switch to JIT, and none can join the parent with JIT on.